The `/workspace` volume of a deleted session may not survive an upgrade of self-hosted Claude Managed Agents from 0.16.0 or earlier on Kubernetes. Volumes of sessions lost in a restore face the same risk, and the deletion is permanent. Rescue what you need before the old release stops. First, find the affected sessions in the log of the dispatcher, the component that manages an environment's sandboxes. Second, copy the files out of those volumes using your own Kubernetes tools.